# Worked Example: Two PINs on One Screen

Suppose a team has integrated the Zoom CoBrowse SDK. A customer starts sharing, and the page shows two different numbers. One comes from the backend's session record, and the other arrives from an SDK event. The agent tries to join and receives `Pin not found`; the same fault can also produce `Cobrowse code not found`.

The troubleshooting guide in the Zoom plugin's cobrowse-sdk skill (the Zoom plugin is a partner-built Claude plugin) calls these two PIN values the most common integration mistake. Applying its advice, the team works through four changes.

**First, the order of events.** The customer's start/share action is what creates the shareable context, the PIN and session, and the agent then joins with that information. If the team had built an "agent creates session" endpoint, that would be the confusion over who creates the session that the guide also describes.

**Second, the PIN to trust.** The team picks the value from this SDK event:

```js
session.on("pincode_updated")
```

The guide treats it as the authoritative support PIN for agent entry.

**Third, the display.** The page is changed to show exactly one primary PIN, clearly labeled "Support PIN". Provisional and debug PINs are no longer surfaced to users.

**Fourth, the links.** The team's agent page can be opened with a PIN in the URL, in the form `?pin=...`. Agents are given freshly generated links and asked to avoid stale bookmarks.